**Q: As the admin, I've let users turn on `CLAUDE_CODE_ENABLE_GATEWAY_MODEL_DISCOVERY` in Claude Code, but I don't want every gateway model showing up. Where do I put the restriction?**

Use the `availableModels` allowlist. With discovery set to `1`, Claude Code builds the `/model` picker from your gateway's `/v1/models` endpoint, then filters the results through whatever `availableModels` list the session receives. Deliver that list through MDM (mobile device management) or a managed settings file. One more step applies if your organization also uses server-managed settings: those can take precedence, so define the allowlist there too, after first checking where server-managed settings apply.